Giving a paused Claude Managed Agents session more room while keeping a limit on it calls for a new cap value, for example moving from `"2000"` to `"3500"` cents ($20.00 to $35.00), provided the new value exceeds the cost consumed so far. The only other accepted change to a session budget drops the limit entirely, and it is one-way: the session can never be given a budget again. That irreversible update is `budget: null`.